`bigid-regulations-and-frameworks` is a skill in the BigID plugin for Claude that generates a compliance evidence report in PDF form. It uses live data from BigID MCP, the plugin's Model Context Protocol connector. The report is mapped against a named regulation, law, executive order or supervisory framework. It can also be mapped against a custom policy that the user uploads.